`Your apiKeyHelper script is failing` is the Claude Code error for an `apiKeyHelper` setting whose command didn't produce a usable key. That setting holds a command that fetches a credential, such as one for an LLM gateway. While it fails, requests go out with a placeholder key. In non-interactive mode the message appears on stderr as `apiKeyHelper failed:`. Run the command directly to learn why it fails, and re-authenticate with your credential provider if it reports an expired session.